**From planning to benchmarking in six steps**

A life scientist can move from planning AI collaboration to measuring new models along a six-part path. It opens with "Lay the groundwork" and "Give AI the context and goals it needs." The middle parts are "Build good habits for working with AI" and "Learn to work agentically." It closes with "Find the edge of Claude's evolving capabilities" and "Set benchmarks for the progress that matters to you." This sequence is the outline of AI Fluency for Scientists, a beta course on Claude Academy.